**The settings file that follows a session into subdirectories**

A session launched several folders deep in a git repository still picks up one project settings file from the top of that repository. Claude Code looks for it at the git repository root regardless of the subdirectory where the session began. The behavior is not universal, since there are cases where Claude Code doesn't use the repository root, and Windows is one of them. The file that loads this way is `.claude/settings.local.json`.